**Our plugin marketplace lives in a huge monorepo. Can Claude Code check out only part of it? A coworker told me to set `skipLfs`.**

The field you want is `sparsePaths`. On a `github` or `git` marketplace source, it's an array of directories for a sparse checkout, so you list just the ones the marketplace needs, such as `[".claude-plugin", "plugins"]`. You can write it in the source object yourself, or pass `--sparse` to `claude plugin marketplace add`, which sets it for you.

Your coworker's suggestion won't change anything. Claude Code accepts `skipLfs` on `github` and `git` marketplace sources, but the field has no effect.